Two things matter when a chat application summarizes its conversation on the side: the user's turns must not be blocked, and unfinished background work must not stop the program from exiting. Python's `threading.Thread` handles the first by running memory updates in the background, and daemon threads handle the second. The Claude Cookbook's session memory compaction recipe, built on the Anthropic Python SDK, combines both in its `InstantCompactingChatSession` class, where each turn can start an update like this:

```python
if self._should_init_memory() or self._should_update_memory():
    self._trigger_background_update()
```